**How aggressively can I cut my Claude prompt to speed things up?**

*Ours has grown over months and I'm tempted to slash it down to a couple of lines. Everyone on the team knows what the task is anyway.*

Your team knows the task, but Claude lacks context on your use case. If the shortened instructions turn out unclear, it might not make the inferences you intended.

A shorter prompt does help latency on the Claude API, because fewer input tokens to process means a faster response. The target is a prompt that is both clear and concise: remove unnecessary details and redundant information, and keep whatever Claude needs to understand your intent. An instruction that appears twice is a good candidate for removal, while the only explanation of who the output is for probably needs to stay.